`.request_id`, `.retries_taken`, `.elapsed`, `.status_code`, `.headers`, `.url` and `.http_response` work the same on raw responses in the `anthropic` Python SDK 1.x as they did in 0.x. All seven are plain attributes of the object that `.with_raw_response` returns. That holds for the sync class `APIResponse` and equally for `AsyncAPIResponse`, the class returned by async clients, where these attributes are never awaited even though body-reading methods such as `parse()` are.

```python
raw = await client.messages.with_raw_response.create(...)
print(raw.request_id, raw.retries_taken, raw.elapsed)
```